A researcher named Oliver is comparing open-source governance models and finds the targets set for Model Context Protocol (MCP) governance surprisingly modest: three meetings here, one decision there. He saved a copy of the document weeks ago and wonders whether it is final.

It is not. The MCP Governance Working Group charter is a v0.1 document and is expected to be revised as the group coalesces. Its success criteria are deliberately conservative for that early version, and they too may change. To avoid citing stale figures, Oliver should consult the charter's Changelog, a dated table at the end of the charter. Revisions to the success criteria are tracked there, and all amendments to the charter are recorded there as well. Comparing his saved copy with the latest Changelog entry tells him whether the text has moved on.